**Q: Am I right that the ad-manager skill won't have Claude add a guarantee to my ad unless I actually offer one?**

You are. The ad-manager skill in Anthropic's Small Business plugin tells Claude to write copy containing only what the owner offers. Ad copy is a public promise the owner is legally responsible for, so an invented guarantee or price is a liability. This headline is marked bad because the owner had mentioned neither promise:

```
Headline: 100% Satisfaction Guaranteed — Same-Day Service, Always
```

The good version sticks to a real offer:

```
Headline: USD 89 AC Tune-Up Before the First Hot Week
```

If a stronger claim would help, the skill says to ask the owner whether it is true rather than writing it and hoping.